**If I leave `routes` out of my tunnel proxy config, does it fall back to something sensible?**

There is nothing to fall back to. In the Claude Enterprise MCP tunnel stack, the `routes` field of `mcp-proxy` has no default, and it is the one proxy setting that is required. Write it as a map in which each key is a route name and each value has the form `scheme://host:port`, with no path after the port:

```yaml
routes:
  tickets: https://tickets.internal.example:8443
```

Because this example uses `https://`, the proxy also needs `upstream.tls.include_system_cas: true` or `upstream.tls.ca_file` to verify the route.